# Where the telemetry keys of Claude Desktop on 3P take effect

Claude Desktop on third-party (3P) has two keys for reports sent to Anthropic. `disableEssentialTelemetry` covers crash, error, and performance reports, and `disableNonessentialTelemetry` covers product analytics. How these keys behave depends on where a device gets its configuration and where its sessions run.

A device configured by a bootstrap server starts with both categories off. Each category stays off unless the server's response sets that category's key to `false`.

An organization that uses the Enterprise Admin Console controls the categories in the console itself, on the **Telemetry & updates** page, where each can be turned on or off.

The keys have no role in a deployment that runs every session on a server and none on the device. There the app sends Anthropic no crash, error, or performance reports and no product analytics. One indirect path exists: if that server sends Anthropic a usage report and accepts counts from the app, the app hands the server counts of its own starts and failures, and the totals become part of that report.

Timing depends on the version. In Claude Desktop 20.24353.0 or later, changing either key to `true` affects an app that is already open: it stops sending that category shortly after its next configuration check, with no restart needed first. The change to `disableNonessentialTelemetry` also reaches Claude Code sessions already running on the device. The user still sees a request to restart the app.